**Get Review Case on Google Cloud, Anthropic managed (beta)**

On Google Cloud (Anthropic managed), the beta Get Review Case endpoint is called through `claude.googleapis.com`. It reads one compliance review case, a record of messages that Anthropic flagged and sent to an organization to review:

```bash
curl https://claude.googleapis.com/v1/projects/$ANTHROPIC_GOOGLE_CLOUD_PROJECT/locations/global/claudeOrganization/invoke/v1/compliance/review/cases/$CASE_ID \
    -H 'anthropic-version: 2026-10-21' \
    -H "Authorization: Bearer $(gcloud auth application-default print-access-token)"
```

The URL contains the Google Cloud project, the `global` location and the case ID. The bearer token comes from the `gcloud auth application-default print-access-token` command.